Claude Sheets is a spreadsheet that lives inside Claude, offered in beta on Pro, Max, Ultra, Team, and Enterprise plans. You ask for a tracker, a budget, or a model, and Claude builds a working sheet. You, your team, and Claude then edit the same cells at the same time. Each sheet is an artifact, and every one you create is saved in the Artifacts tab. The beta covers common spreadsheet work, and a single sheet can hold over 500,000 filled cells.